A friend sent Aisha, a podcast producer, a GitHub address and said, "My Claude tools are in there." Aisha expected to download the files and upload them to Cowork one at a time.

Cowork can read the repository as a marketplace, a place to install plugins from, as long as it contains plugin packages. Aisha opens **Customize** in the sidebar, selects **Plugins**, selects **Add marketplace**, and enters the repository's URL. Cowork accepts the standard form, and for GitHub it also accepts a shorthand:

```
https://github.com/owner/repo
owner/repo
```

Once the repository is added, the plugins defined in it appear alongside plugins from other marketplaces. She installs them the same way: she selects a plugin and clicks **Install**.